# Worked example: tracing a memory that was deleted

A developer notices that `/preferences/formatting.md` is gone from a memory store and wants to see its history. She still has the memory's ID, `mem_011CZkZ9X2dpNyB6YbtxvB6e`. The Claude API's beta List Memory Versions endpoint, `GET /v1/memory_stores/{memory_store_id}/memory_versions`, lists the version history of the store named by its `memstore_...` ID, and the `memory_id` query parameter narrows that history to a single memory. Deleting a memory does not break this filter.

```bash
curl "https://api.anthropic.com/v1/memory_stores/$MEMORY_STORE_ID/memory_versions?memory_id=mem_011CZkZ9X2dpNyB6YbtxvB6e" \
    -H 'anthropic-version: 2026-10-21' \
    -H 'anthropic-beta: agent-memory-2026-07-22' \
    -H "Authorization: Bearer $ANTHROPIC_API_KEY"
```

Suppose three versions come back, newest first. She reads the `operation` field of each one.

1. **`deleted`.** This entry marks the removal, and it shows up as long as the memory's versions are retained. Its `content`, `content_size_bytes` and `content_sha256` fields are `null`, so it says nothing about what was removed.
2. **`modified`.** An update changed the memory's `content`, its `path`, or both. A write that an agent made through the filesystem mount would carry the same label. Because this version directly precedes the deletion, it is the one that records the deleted content's size and hash while it is retained.
3. **`created`.** Every memory's lineage starts with a version of this kind.

These same three values work as the `operation` query parameter. A request with `operation=deleted` returns only versions that record a deletion, which would have helped her had she not known the memory's ID.